A principal at a buyout firm has seen deal workbooks with accurate figures that never say why the owners are selling, who manages the company or which data was missing. He wants that background captured from the start.

The datapack-builder skill, from the Investment Banking plugin in Anthropic's financial-services GitHub repository, assigns this to Step 1.5, "Note key context". It is the last step of Phase 1, Document Processing and Data Extraction. The skill tells Claude to record five things: the transaction structure and rationale, the management team background, investment highlights from the source materials, risk factors and considerations, and any data gaps or inconsistencies. The principal's concerns map onto that list. The reason for the sale falls under transaction rationale, the managers under team background, and a missing year of figures under data gaps.